**Q: Can I narrow the usage and cost reports to just Claude Meetings or Claude Science with the Anthropic Python SDK? And which version do I need?**

Both products are in the product filter of the usage and cost reports, but they arrived in different releases. Version 2.21.0 of the Anthropic Python SDK (2026-12-14) added Claude Meetings to the filter, and version 2.23.0 (2026-12-18) added Claude Science. To filter on either one with a single install, use 2.23.0, the release that added the second of the two.

Version 2.21.0 also added chat and session tags to the usage and cost reports.